Resending a declined request to the same Claude model usually produces another refusal. Switching models tends to succeed, because safeguards are specific to each model and a different one can usually answer. The user then receives a response written by the second model, and that model may be less capable than the one first chosen. On the Claude API, routing an identical request to another model after a refusal is called fallback.